**The `_vendor` entries in `pyproject.toml`**

The `_vendor` entries in the `pyproject.toml` of the Anthropic SDK for Python exclude the vendored httpx-aiohttp code from the SDK's own linting and type-checking. That code is a copy of a third-party library kept in `src/anthropic/_vendor/httpx_aiohttp/`. It is left out of those checks so that it stays easy to compare with the upstream httpx-aiohttp project.